**I'm new to the Claude Code extension for VS Code. Can I install a plugin with a command, and why didn't signing in to the Console give me an API key?**

Claude Code 2.1.353 explains both. The VS Code extension gained two forms of the install command, and each opens that plugin's install step:

```
/plugin install <plugin>@<marketplace>
/plugin install <plugin> --marketplace <source>
```

As for the key, 2.1.353 changed the "Anthropic Console" sign-in in VS Code so that it no longer creates an API key on most setups. If you want a key to be created, choose the option labeled "Anthropic Console (API key)" instead.